Generating testing workpapers, selecting audit samples and classifying control deficiencies are tasks that come up in Sarbanes-Oxley (SOX) 404 compliance work. In the Finance plugin for Claude, the skill intended for these tasks is `audit-support`. What it brings to them is a methodology for testing controls, along with sample selection and standards for documentation.